The Update Session endpoint for Managed Agents (beta) on Claude Platform on AWS has this URL:

```
https://aws-external-anthropic.$AWS_REGION.api.aws/v1/sessions/$SESSION_ID
```

The AWS region is part of the hostname, placed between `aws-external-anthropic` and `api.aws`. After the host comes the same path used at `api.anthropic.com`, `/v1/sessions/` followed by the ID of the session to change. A `POST` to this address updates that session, for example by setting its human-readable `title`.